Retrying hasn't helped the developer of a library-cataloging service, whose script gets a `400` every time it tries to flag a customer as qualifying. The cached list ID in the script's config is months old.

A user profile update (`POST /v1/user_profiles/{id}`) that marks an end customer as eligible for zero data retention (ZDR) returns `400` in four cases:

- The `platform-efs-attestation-2026-11-05` beta header is missing.
- The `elst_` ID, which identifies an eligibility list version, isn't a published version or belongs to a retired one.
- The organization doesn't have access to the eligibility list.
- The request sent the `policy` value, but the organization has to name a list version.

The old ID makes the second case worth checking first. If that version was retired, the developer matches the customer against the newest version and marks them with that version's ID.